**Comparing the ways to take part in Code w/ Claude 2026 Tokyo**

Code w/ Claude 2026 Tokyo offered several kinds of activity, and they differed in timing, in how attendees joined them and in language.

| Activity | When | How to join |
|---|---|---|
| Founder stage talks | Scheduled slots, morning and afternoon | Follow the agenda |
| Builder stage talks | Scheduled slots, morning and afternoon | Follow the agenda |
| Workshop | Scheduled slot | Follow the agenda |
| Demos | All day | Drop by between sessions |
| Office hours | All day | Sign up in advance |

The workshop listed by title was "Tool, skill, or subagent? Decomposing an agent that outgrew its prompt," with Karan Sampath of Anthropic, at 14:00 – 14:45 Japan Standard Time. Demos and office hours both ran for the whole day, and the difference between them was planning: a demo could be visited in a gap between sessions, while office hours asked attendees to register ahead of time.

Language followed a simple pattern. English was the primary language of the sessions, and a smaller number were given in Japanese and labeled as such on the agenda, among them "The last mile is the spec" and "Code less, query more with sub-agents and data." Simultaneous interpretation was provided live, in both directions between the two languages, for the length of the event. Office hours were conducted in English.

For anyone who was not there, keynotes, demos and conversations with the teams behind Claude were recorded at the Tokyo event and can be replayed.